**Q: I've always been told that a settlement label on a letter isn't enough to protect it. Does the claude-for-legal drafting skill account for that?**

It does. The fourth item of the pre-draft checklist in the `demand-draft` skill, from Anthropic's litigation-legal plugin, notes that settlement-communication protection "attaches from conduct and context, not merely from labeling the communication." The relevant rule is FRE 408 in federal court and the state equivalent otherwise. The item calls for researching the protections that apply in the forum. It also asks the user to confirm whether the draft will include or omit settlement-communication markers, and that the letter will be structured so that its substance, not just the label, supports the chosen posture.